Sofia's parser assumed every grant target has a prefixed ID, and it rejected a record whose target was a Google Cloud project number. She is processing `org_capability_grant_added` and `org_capability_grant_removed` activities from the Claude API's compliance activity feed, `GET /v1/compliance/activities`. These record capability grants being added to or removed from a principal: a workspace, a role, or a cloud account linked in the Verification Portal.

The fix is to read `principal_type` before interpreting `principal_id`. The type is `workspace`, `rbac_role`, `aws_account`, `google_cloud_project` or `unspecified`. The `principal_id` string holds the tagged ID of a workspace or role, an AWS account ID, or a Google Cloud project number, so its format varies with the kind of principal.

More `principal_type` values may be added over time. Sofia should give her parser a fallback branch that keeps records with an unfamiliar type instead of failing on them.